# Creating breakout rooms on mobile: the creator helper

On iOS and Android, the Zoom Meeting SDK divides breakout room work between two helper objects. A creator helper makes rooms, and an admin helper manages them afterwards. This passage covers the creator as it is presented in the breakout rooms reference of the Zoom plugin for Claude, a partner-built plugin in anthropics/knowledge-work-plugins.

In Kotlin, the path starts at `ZoomSDK.getInstance()`, continues to `meetingService`, and ends at `inMeetingBreakoutRoomController`. That controller supplies both helpers, through `getCreatorHelper()` for creation and `getAdminHelper()` for management. On iOS the creator has the type `MobileRTCBOCreator`.

Each platform can create rooms by count or by name, but the samples report the outcome differently. Android returns an error code from the call, and success means that it equals `SDKError.SDKERR_SUCCESS`.

```kotlin
val error = creator?.createBreakoutRoom(5)  // Create 5 rooms
if (error == SDKError.SDKERR_SUCCESS) {
    Log.d("Breakout", "Rooms created")
}
creator?.createBreakoutRoomWithName("Engineering")
```

On iOS the result arrives in a completion block as an `NSError`, which the code inspects for failure. The selector `createBreakoutRoom:completion:` takes a number of rooms, such as 3, and the named form looks like this:

```objc
[boCreator createBreakoutRoomWithName:@"Engineering" completion:^(NSError *error) {
    // Handle result
}];
```

The number of rooms has a ceiling that depends on the account. The reference lists a maximum of 50 rooms and 500 participants in total for a Standard account. With the Large Meeting Add-on, those figures rise to 100 rooms and 1,000 participants in total.